**Moving one Claude Agent SDK agent from executive to technical readers**

Detailed, implementation-focused answers and executive-style answers can come from the same agent. The Claude Cookbook's Python chief of staff agent demonstrates this by sending one prompt twice while keeping the model (`claude-opus-5-5`), the working directory and `setting_sources=["project"]` unchanged. A single line in `ClaudeAgentOptions` differs between the two clients:

```python
settings='{"outputStyle": "executive"}'   # first client
settings='{"outputStyle": "technical"}'   # second client
```

That line is the `settings` value, and it selects the output style, the markdown file defining how the agent writes.